Chat and Cowork numbers both dropped in Dmitri's adoption report while an unfamiliar line grew, and his manager asked whether people had stopped using them. Dmitri reads the legacy Claude Enterprise endpoint `GET /v1/organizations/analytics/usage_report` with a `read:analytics` API key and `group_by[]=product`.

The growing line is `chat_cowork_unified`, which stands for Chat and Cowork unified: Cowork's features inside claude.ai chat. When a member has it turned on, that member's chat and Cowork usage is reported under `chat_cowork_unified` instead of `chat` or `cowork`. To follow overall chat and Cowork activity, Dmitri should read all three values together. He can pass the value in the `products[]` filter only where Chat and Cowork unified is available. For new integrations, `GET /v1/organizations/analytics/usage` in the Usage and Cost Analytics API is the endpoint to use.